Delulus Director is a plugin in the Claude marketplace, listed at claude.com/marketplace/plugins/delulus-director. Its audience is students of the Delulus Productions filmmaking course, and what it offers them is course guidance. According to its listing, that guidance spans seven areas: story, the Script Draft, characters, directing, performance, editing and video prompts.